`managed-agents-2026-04-01` is the beta header for Claude Managed Agents, the product in which reusable agent configurations shape Claude's behavior in sessions. The feature has beta status on every platform that offers it: the Claude API, Amazon Bedrock, Claude Platform on AWS, and Claude Models on Google Cloud (Anthropic managed). Amazon Bedrock carries a caveat, because some aspects of agent setup work differently there.